The example `legal.local.md` playbook in the README of Anthropic's Legal Productivity Plugin is a template for an organization's standard legal positions. Under Contract Review Positions it covers six clause types: limitation of liability, indemnification, IP ownership, data protection, term and termination, and governing law. Two more top-level headings follow. NDA Defaults holds terms for non-disclosure agreements, and Response Templates is where paths to template files or inline templates for common inquiries are configured.

```markdown
# Legal Playbook Configuration

## Contract Review Positions

## NDA Defaults

## Response Templates
```